Can a client send a `user.message` to a Claude Managed Agents session that has stopped with `stop_reason: requires_action`? By default it cannot, since a session waiting on the client takes only settle events, such as `user.tool_result` or `user.interrupt`, which resolve work already under way. The answer usually becomes yes when the session uses async tools, which typically let a message through in addition to settle events.